**I figured the Anthropic SDK merges my in-code OpenTelemetry settings with the environment variables, key by key. Our `ANTHROPIC_OPEN_TELEMETRY_TRACES_MAX_CONTENT_BYTES` value seems to be ignored, though. Why?**

There is no key-by-key merge. Once you pass the OpenTelemetry option to the client, it overrides that option's environment variables as a whole, nested keys included. A nested key that you omit takes its default value even when its variable is set.

```python
client = Anthropic(open_telemetry={"traces": {"content_mode": "content"}})
```

This Python client leaves out `traces.max_content_bytes`, so it uses the default limit of 0.75 MB per span rather than your variable. Put every value that you need into the option itself.

The option is `open_telemetry` in Python, `openTelemetry` in TypeScript, Java and PHP, `OpenTelemetry` in C#, `option.With…()` in Go, and `.open_telemetry()` in Rust.